**Don't add a shared proxy range to a Claude IP allowlist**

Putting a shared proxy egress range on an organization's Claude IP allowlist lets in the proxy vendor's other customers too, so an egress address belongs there only if it is dedicated to the organization. Even then it is the second choice for getting Claude Code connected to Claude in Chrome. The first choice is to give the extension's bridge traffic the egress already used by `claude.ai` and `api.anthropic.com`, for instance through one Netskope steering policy or Zscaler app segment that also includes `bridge.claudeusercontent.com`.